A veterinary clinic chain wants Claude to read its appointment system through an MCP tunnel in Claude Enterprise. The clinic's network sends outbound traffic through a corporate web gateway, so the developer adds a made-up key for that gateway's address to the tunnel's proxy file. Afterward the proxy won't start.

The proxy settings in the MCP tunnel stack configure `mcp-proxy`, the component that connects to your MCP servers. They do not describe a forward proxy such as the clinic's gateway. `mcp-proxy` also refuses to start when its configuration holds a key that it doesn't recognize, which explains the failure.

The fix is to remove the invented key. The proxy settings are `routes`, `upstream.allowed_ips`, `upstream.tls.ca_file`, `upstream.tls.include_system_cas` and `log_level`. A dot in these names marks a nested key, so `upstream.allowed_ips` is `allowed_ips` written under `upstream`. Of the five, `routes` alone is required.